A director approving the adoption of an AI incident helper asks what ongoing effort the team should expect once setup is done. Anthropic's On-Call Kit (anthropics/oncall-kit) describes life after setup as three loops at three speeds. The per-incident loop is triage → verify → log. The weekly loop brings a handoff with on-call health, a drift check, and promotion PRs, which move recurring patterns from `lessons.md` into reference files. The quarterly loop is replay re-validation, running past incidents against the playbooks again, and it matters especially after infrastructure changes. According to the kit, the team's time goes to reading the handoff and merging small pull requests, while the judgment calls stay with humans.